On his first day wiring video calls into a recruiting portal, a junior developer types in the credential a colleague read out to him. The join attempt comes back saying the key is not valid.

In the Zoom Meeting SDK for Web, that message is "API Key is invalid" (Error 3704), and it means the SDK Key was rejected. The troubleshooting guide in the Zoom plugin for Claude names three causes: a typo in the SDK Key, an SDK Key that comes from a different app type, and an SDK Key that has not been activated.

The guide's solution is to verify that the key in use exactly matches the SDK Key in Zoom Marketplace. He opens Marketplace and compares the two values character by character, since a key passed along by voice is an easy place for a typo.